**Q: With Claude in our incident channel, I assume only the person who tagged it can direct it, and everyone else just watches. Is that right?**

That's not how it works. With Claude Tag, in public beta and currently available in Slack, Claude is a member of the channel under its own identity, and anyone in the channel can guide and action the incident response. Any team member can test hypotheses, explore new options and investigate in real time.

The conversation and the institutional knowledge stay in the channel where the team is already working, and the channel history adds to auditability. The AI-native SDLC playbook describes this shared response as part of Stage 6 (Maintain).